**Q: A colleague insists Voyage AI is the mandatory embeddings option for anyone building with Claude. True?**

No. Anthropic does not offer an embedding model of its own, so embeddings (numerical representations of text for measuring semantic similarity) come from an outside provider. Anthropic's embeddings guide walks through Voyage AI by MongoDB, which it presents as one provider with a wide variety of models and capabilities.

Being covered in the guide doesn't make it a requirement. The same guidance says you should assess a variety of embeddings vendors to find the best fit for your specific use case. Put Voyage AI on your shortlist if you like, compare it with other vendors, and choose based on what your application needs.